**Three kinds of excess activity, and the prompt for each**

When a Claude application feels too busy, the cause can be concurrency, breadth or deliberation. Each has its own remedy, so the first task is telling them apart.

*Concurrency* is the number of tool calls that run at once. Claude's latest models execute independent calls in parallel without being told to: several speculative searches in a research task, several file reads to build context quickly, several bash commands together. Parallel bash can even bottleneck system performance. The remedy is a pacing instruction: "Execute operations sequentially with brief pauses between each step to ensure stability."

*Breadth* is how much Claude investigates before acting. Claude Opus 4.6 does more upfront exploration than its predecessors, especially at higher `effort` settings, and might pursue multiple research threads unprompted. This work often helps the final result, so the aim is to tune it. Swap a blanket default such as "Default to using [tool]" for "Use [tool] when it would enhance your understanding of the problem." Remove lines such as "If in doubt, use [tool]," which cause overtriggering. If the model stays overly aggressive, lower `effort`.

*Deliberation* is how often Claude thinks before replying. A large or complex system prompt can lead Claude to think more often than you want. The prompt can then say when thinking is warranted:

```text
Thinking adds latency and should only be used when it will meaningfully improve
answer quality - typically for problems that require multistep reasoning. When in
doubt, respond directly.
```

That text is not the best tool everywhere. Depending on the model, the effort level can be the better control over thinking.